To keep replies tidy, a developer building a recipe-costing agent for a bakery's desktop software runs every action Claude Sonnet 5.6 asks for, then sends back one combined summary: "clicked, typed, took a screenshot."

The computer toolset (`computer_toolset_20260801`), the current form of computer use on the Claude API, expects a different reply. Claude Sonnet 5.6 often issues several calls in one turn, each a separate `tool_use` block such as `left_click`, `type` or `screenshot`. The application answers with one `tool_result` per call, all placed in the next `user` message, and each result echoes this field:

```json
"toolset_name": "computer"
```

For the three-call turn above, that means three results. The click and the typing can each return `OK`, and the `screenshot` result carries the image.